**How to create a hookify rule**

The hookify plugin (anthropics/claude-plugins-official) reads rules from markdown files that pair a pattern with a message for Claude. Its writing-hookify-rules skill gives a six-step workflow.

1. **Identify the unwanted behavior.**
2. **Determine which tool is involved**, such as Bash or Edit.
3. **Choose the event type.** The options are `bash` for Bash commands, `file` for file edits, `stop` for completion checks, `prompt` for user input and `all` for all events.
4. **Write the regex pattern.** Test it before use, either at an online tester such as regex101.com with the Python flavor selected or from the shell:

```bash
python3 -c "import re; print(re.search(r'your_pattern', 'test text'))"
```

5. **Create the file** `.claude/hookify.{name}.local.md` in the project root. Every rule belongs in `.claude/` under a descriptive name, and the skill says to add `.claude/*.local.md` to `.gitignore`. The smallest working rule has four frontmatter fields and a message:

```markdown
---
name: my-rule
enabled: true
event: bash
pattern: dangerous_command
---

Warning message here
```

6. **Test immediately.** Hookify reads rules dynamically on the next tool use.

When a single pattern is not enough, step 5 changes slightly: `pattern` gives way to a `conditions` list, and each item names a `field`, an `operator` and a `pattern`. Bash rules check the field `command`; file rules can check `file_path`, `new_text`, `old_text` or `content`; prompt rules check `user_prompt`. The operators available are `regex_match`, `contains`, `equals`, `not_contains`, `starts_with` and `ends_with`.